**Q: Reviewing a pull request for Linked billing. In OAuth terms, what flow should I be checking it against, and which component talks to Anthropic for the tokens?**

Check it against the authorization code flow with PKCE, which is what Linked billing uses to link a customer's Claude organization to your app. The work is split between two components. The customer's browser carries the one-time code: after approval, `auth.claude.com` redirects the browser, and the browser hands the code to your back end. The code exchange itself is your back end's job. It sends the code to `auth.claude.com` and gets the connection ID and OAuth tokens in return. Linked billing belongs to Claude Platform OAuth, a beta whose endpoints and parameters can change.